Slowing programming students down at key moments is the aim of an editor that stays locked at the start. It opens only once a student's plain-language description, sharpened by Claude's clarifying questions, could be implemented by a competent programmer with no guessing. Python coding follows without autocomplete. In the chat panel, reference questions get direct answers, while reasoning questions get counter-questions instead of fixes, so the student does the thinking. This IDE is Maieutic, Paula Vásquez-Henríquez's third-place project in the Built with Opus 4.7 hackathon.